**A tutorial told me prompt caching is under `client.beta` in Anthropic's Python SDK, but my script crashes saying the `Beta` object has no `prompt_caching` attribute. Was the feature removed?**

The feature still exists, and the tutorial is out of date. `AttributeError: 'Beta' object has no attribute 'prompt_caching'` typically appears when you follow outdated code examples or after you upgrade the SDK. Prompt caching is available on `client.messages`, without the beta prefix.

This Python call is the one that fails:

```python
client.beta.prompt_caching.messages.create(**params)
```

Replace it with the ordinary Messages API call:

```python
client.messages.create(**params)
```

Caching is then enabled through the request itself, either with `cache_control={"type": "ephemeral"}` at the top level or with `cache_control` on individual content blocks.